An engineering director messages the Claude Enterprise administrator: her team has run out of allowance mid-month and needs more. Approving would take a minute, but the administrator first wants to know where the money went.

Claude Academy's example company, Pluto, faced the same request. Pluto had set a mid-range model as its organization default and reviewed the analytics dashboard monthly. In month two, its Platform group hit its spend cap and asked for an increase. The review showed that most of the spend was the most capable model running routine pull-request summaries. Pluto lowered the default model on the Engineering role, which Platform's members hold, and left the cap where it was. The following month Platform stayed under its cap while doing the same volume of work. The administrator can run the same check: open the dashboard, view spend by model, and compare it with the role's default model.